**`effort`: name it, then measure it**

Claude's `effort` parameter, which governs token spend per response, comes with two recommended habits. First, specify the level instead of inheriting it, since defaults are not uniform across models and the right starting point depends on both model and workload. Claude Sonnet 4.6 illustrates this: its default is `high`, yet `medium` is its recommended level for most applications. Second, run evaluations on your own use cases ahead of deployment, because a given level affects different task types differently.